"Tagged symbols" are how the Anthropic Ruby SDK represents enum values. They are always primitives at runtime, while the Sorbet type checker sees a type that combines the enum with `Symbol`. The SDK uses them because it doesn't depend on `sorbet-runtime` and therefore cannot provide `T::Enum` instances.

```ruby
# :auto
puts(Anthropic::MessageCreateParams::ServiceTier::AUTO)

# Revealed type: `T.all(Anthropic::MessageCreateParams::ServiceTier, Symbol)`
T.reveal_type(Anthropic::MessageCreateParams::ServiceTier::AUTO)
```